Kwame maintains the chat view of an inbox assistant. Some replies should have a row of buttons underneath and others none, and his first attempt leaves an empty strip under plain messages.

`MessageRenderer` (`client/components/MessageRenderer.tsx`) in the Actions Specification (v2) of the Claude Agent SDK email-agent demo handles this. Below the message content it renders one `ActionButton` per entry in `message.actions`, the one-click operations attached to the reply. It does so only when the array exists and is non-empty, and it keys each button by `instanceId`:

```typescript
{message.actions && message.actions.length > 0 && (
  <div className="flex gap-2 mt-3 flex-wrap">
    {message.actions.map(action => (
      <ActionButton
        key={action.instanceId}
        action={action}
        onExecute={handleActionExecute}
      />
    ))}
  </div>
)}
```

A click runs `handleActionExecute`, which uses `sendMessage` from `useWebSocket()`:

```typescript
sendMessage({
  type: "execute_action",
  instanceId,
  sessionId: message.sessionId
});
```